Antibody developability rules such as TAP do not carry over to miniproteins, and miniproteins have no validated computational developability gauntlet of their own. Both claims come from binder-gauntlet, Anthropic's skill for checking designed binders in the anthropics/life-sciences repository, and they shape how it reports results. A pass or a fail is given only when a literature threshold backs it. Everything else is reported as descriptor values, set against reference proteins where those are available, with no invented cut-offs.